Marcus tidied his projects folder over the weekend and renamed a few directories. On Monday he starts Claude Code with the same saved command as always, and it prints `Plugin path not found: <path>`, with his old folder in place of `<path>`.

The session was started with a plugin path that Claude Code cannot find. The repair is to fix the path that he started the session with, so Marcus updates his saved command to point to the renamed folder and launches again.

His coworker Ana sees the same message under different conditions: her plugin is synced from claude.ai. For a synced plugin the recovery is two steps in this order. She restarts Claude Code first, and then she runs this command:

```
/reload-plugins
```